`anthropic[webhooks]` is the extra of the Python SDK that installs the `standardwebhooks` package. A webhook handler for self-hosted Claude Managed Agents workers (beta) imports that package next to `anthropic` itself:

```python
import anthropic
import standardwebhooks  # installed by the anthropic[webhooks] extra
```

The import gives the handler access to `standardwebhooks.WebhookVerificationError`, the exception it catches when `client.beta.webhooks.unwrap()` rejects the signature on an incoming payload.